**Q: I inherited code on the Zoom Windows Meeting SDK that uses `IMeetingSmartSummaryHelper`. I think that one's been deprecated. Is that so?**

A: Yes, it is deprecated. The Zoom plugin's singleton hierarchy guide, in Anthropic's knowledge-work-plugins repository, tags `IMeetingSmartSummaryHelper` as a deprecated leaf. It is one of three Level 3 helpers under `IMeetingAICompanionController`, the cross-platform controller for AI Companion features that sits below `IMeetingService` and is obtained with `GetMeetingAICompanionController()`. The other two helpers, `IMeetingAICompanionSmartSummaryHelper` and `IMeetingAICompanionQueryHelper`, carry no deprecation mark. Watch the names, since the deprecated helper and `IMeetingAICompanionSmartSummaryHelper` differ only by the "AICompanion" part.